# Troubleshooting: setting up Claude Tag billing

These entries cover problems that admins meet when funding Claude Tag, which is Claude in Slack, or when setting its spend limit, the monthly cap on its use of the organization's usage balance.

## Claude doesn't respond in channels on a Team plan

A Team plan starts without a usage balance, and Claude won't answer in channels until the balance is funded. Purchase credits at `claude.ai/admin-settings/usage`, then set a spend limit. Both steps are required on Team.

## The usage page sends me to my own settings

The page at `claude.ai/admin-settings/usage/claude-tag` isn't shown to everyone. You land on personal usage settings if any of these is true:

- Your organization is a trial that hasn't enabled usage billing.
- You are on a single-seat Team plan.
- Your admin role can't view billing.

An organization with a hybrid desktop deployment is redirected to personal settings.

## The page isn't available, and we buy through a reseller

This is expected. When an organization bills through a reseller, its usage is funded through that reseller. The usage page is unavailable, and the steps for setting a spend limit don't apply.

## I can't find a separate limit for each workspace

The spend limit is a single amount, entered in your organization's billing currency, that applies across all paired workspaces.

## I entered the wrong amount

Return to the usage page and enter a new one. The limit can be changed whenever you like, and it resets when each month starts.